# Worked Example: An Owner Verifies `example.com` for Claude SSO

Priya wants her company's Claude Team plan to use single sign-on (SSO), so that staff log in through the company's Identity Provider (IdP). She checks her role first. Team and Enterprise plans require an Owner or Primary Owner, and she is an Owner. For a Claude Console organization, she would have needed to be an Admin.

On the **Organization and access** page she clicks "Add or edit domains" in the **Domains** section. The **Update organization email domains** modal opens. She enters `example.com`, clicks "+", and clicks "Save." The domain is now listed under **Domains**, so she clicks "Verify" beside it, types `example.com` into the text box, and clicks "Continue."

Priya expects to see WorkOS during this work. WorkOS is Anthropic's provider for domain verification and SSO setup, and administrators are taken through a WorkOS setup flow when they configure SSO and provisioning features. She finds her IdP in the WorkOS Integration documentation, ready for the later SSO step.

The setup screen displays a TXT record. Priya copies its value with the copy button and stores it in her notes before doing anything else. Once a domain shows as Pending, the admin console never displays that value again. Losing it would force her to remove `example.com` and add it back, which generates a different value.

With the string saved, she adds the TXT record at her DNS provider, waits for the change to propagate, and closes the instructions page when the green "Verified" badge appears.